**`client.beta.memory_stores.memories.update` (Anthropic Python SDK)**

The `client.beta.memory_stores.memories.update(...)` method corrects a file in a Claude Managed Agents memory store that the agent got wrong. A memory store is a set of files that the agent reads and writes under `/mnt/memory/` and that persists across sessions, and the application has read and write access to the same files through the API. The method is part of the Claude Managed Agents public beta, whose API may change before general availability.

```python
client.beta.memory_stores.memories.update(...)
```